A developer is comparing four Claude models for a spreadsheet-formula assistant. She swaps only the model name between runs and treats the comparison as like for like, until she wonders whether each model was reasoning at the same setting.

They weren't all at the same setting. The effort parameter steers adaptive thinking, the mode in which the model decides how much to think, and its default on the Claude API varies:

| Model | Default effort | Thinking |
| :---- | :---- | :---- |
| Claude Fable 5.2 | `high` | Adaptive (always on) |
| Claude Opus 5.6 | `medium` | Adaptive (always on) |
| Claude Sonnet 5.6 | `medium` | Adaptive (always on) |
| Claude Haiku 5.5 | `medium` | Adaptive |

Fable 5.2 ran at `high` and the other three at `medium`, so she should set effort explicitly to one value. Haiku 5.5 also stands apart because its thinking is listed as adaptive without "always on".